Zero threads against 201 threads was the gap between two ways of searching the same Gmail label. Querying by ID, `label:Label_2`, found 0, while querying by display name, `label:Leads`, found 201, with both searches made in one inbox at one moment. A count of 219 messages from `list_labels` showed that the "Leads" label was populated. The figures come from the Gmail inbox traps guide in Anthropic's Small Business plugin.